Inside a cloud function with a small memory allowance, a developer at a ticket-resale site tallies how many events each Claude reply produces while an event description is written. The function never reads the finished description, so holding a growing copy of it is wasted space.

The Anthropic Python SDK has a lower-memory way to stream. Passing `stream=True` to `client.messages.create()` returns only the raw event iterator:

```python
count = 0
for event in client.messages.create(
    model="claude-opus-5-6",
    max_tokens=64000,
    messages=[{"role": "user", "content": "Describe a jazz festival for ticket buyers"}],
    stream=True,
):
    count += 1
```

This suits code that needs raw events and nothing more. The price is that the SDK does no final-message accumulation in this form, so nothing assembles the complete reply. Should the function later need the whole description, the recommended `client.messages.stream()` helper accumulates state and exposes `get_final_message()`.